In the Template Creation Guide of the legal-response skill, part of Anthropic's Legal Productivity Plugin, the first step is Define the Use Case. It asks what type of inquiry the template addresses, how frequently it comes up, who the typical audience is and what the typical urgency level is. The second step, Identify Required Elements, asks what information must be included in every response, what regulatory requirements apply and what organizational policies govern that type of response.